**Generic vectors are easy to get, but my problem needs matrices with controlled commutation. Is there a standard bridge?**

The "Construction Patterns" reference of the math-olympiad skill, in the GitHub repository anthropics/claude-plugins-official, gives one under the label "Rank-1 from vectors". When matrices are needed instead of vectors, take rank-1 idempotents `A_i = v_i w_i^T`. Each such matrix is the projection onto `span(v_i)` along a complementary hyperplane. According to the skill, this turns genericity of the vectors into commutator conditions on the matrices: `[A_i, A_j] = 0` if and only if a specific determinant vanishes. The note sits within the skill's moment curve pattern, where `(1, t, t², ..., t^{k-1})` at distinct parameter values yields vectors in ℝ^k of which any k are linearly independent.